**Shortest Python to print the ID and status of an agent's Claude Managed Agents sessions?**

Filter by `agent_id` and read the page's `data`. With the Python SDK and Claude Managed Agents (beta), where `agent` is your agent object:

```python
page = client.beta.sessions.list(limit=1, agent_id=agent.id)
for listed_session in page.data:
    print(f"{listed_session.id}: {listed_session.status}")
```

Note that `page.data` covers that one page, and `limit=1` makes the page a single session. To reach other pages by hand, pass `page.next_page` or `page.prev_page` as the `page` argument of another `list` call. If you only ever move forward, iterate over the page object itself, which is directly iterable.